Custom tool names and skill versions each gained a rule in self-hosted Claude Managed Agents releases after 0.17.0, and breaking either one blocks sessions from starting. A custom tool's name can't begin with `ant__`. A coordinator and its subagents must write any given skill's version the same way, and `latest` is treated as different from the newest version number. To fix a skill mismatch, settle on one value and then point the coordinator to the updated subagents.